# The six steps of DestVI deconvolution, in order

Anthropic's GitHub repository anthropics/knowledge-work-plugins holds the bio-research plugin, whose scvi-tools skill includes the file `references/spatial_deconvolution.md`. The file treats spatial transcriptomics analysis with two methods, resolVI for building spatial models and DestVI for deconvolution, which means estimating cell type proportions at each spatial spot. Its DestVI workflow runs in this sequence.

**Step 1: load the spatial data.** The Visium dataset is read in as `adata_spatial`.

**Step 2: load the single-cell reference.** `sc.read_h5ad("reference_scrna.h5ad")` produces `adata_sc`. Raw counts and cell type annotations are both required of this dataset. The annotations are found in `obs['cell_type']`, and the counts are copied into `layers["counts"]`.

**Step 3: prepare the data.** Both datasets are subset to the genes they have in common.

**Step 4: train the reference model.** CondSCVI, a conditional scVI model, consumes the two things that Step 2 demanded: `layer="counts"` points to the counts and `labels_key="cell_type"` to the annotations. The model is created with `n_latent=20` and trained with `max_epochs=200`, after which the training history is plotted.

```python
scvi.model.CondSCVI.setup_anndata(
    adata_sc,
    layer="counts",
    labels_key="cell_type"
)
sc_model = scvi.model.CondSCVI(adata_sc, n_latent=20)
sc_model.train(max_epochs=200)
sc_model.history['elbo_train'].plot()
```

**Step 5: train DestVI.** The spatial model is built from the trained reference model and trained on the spatial data.

**Step 6: get cell type proportions.** The trained DestVI model infers the proportions at each spot.